# Which target should you pass to `claude plugin eval`?

The target is the argument that tells Claude Code's `claude plugin eval` command which plugin to load and which eval cases (test prompts with graders) to run. The command needs Claude Code v2.1.269 or later. Pick the form by where the plugin lives and how much you want to run.

**You are developing the plugin and want the whole suite.** Pass its root directory, usually `.` from inside it. All cases under the eval directory run with that plugin loaded. With no target at all, the current directory is used as the path.

**You are tuning one case.** Name its `prompt.md` or `case.yaml` file. Only that case runs, and the enclosing plugin is loaded.

**You installed the plugin rather than writing it.** Use `name` or `name@marketplace`. The plugin and the cases in its eval directory are read in place or from the installed copy. Results land in `./evals/results/` under your current directory, or in `./<dir>/results/` if you pass `--eval-dir`.

**It is a skills-directory plugin.** Use `name@skills-dir`, which behaves the same way as an installed name.

**You load the plugin folder with `--plugin-dir`.** Use `name@inline`, taking the name from the plugin's `plugin.json`. Every case of that folder runs. This form has a higher version floor: Claude Code v2.1.349 or later.

```bash
# whole suite, from the plugin root
claude plugin eval .

# one case
claude plugin eval evals/changelog-from-diff/prompt.md

# skills-directory plugin
claude plugin eval my-plugin@skills-dir

# folder loaded with --plugin-dir
claude --plugin-dir ./src plugin eval my-plugin@inline
```